A community volunteer in the Model Context Protocol (MCP) project brings two requests to the MCP Governance Working Group. He wants it to rewrite a paragraph on a community page assigned to a different owner, and he wants it to rule on a rude exchange that he witnessed.

The group's charter limits what it can do with either. For a page owned outside the working group, the group proposes the change to that owner, and the owner decides. He can help draft the wording, but the group cannot land it.

The second request is out of scope. Handling individual Code of Conduct incidents, including receiving, investigating and adjudicating reports, is done elsewhere. The group's part is the Code of Conduct text and the adjacent reporting and escalation documentation, not decisions on particular cases.